**The Token field on a tunnel's detail page**

**Token** on the tunnel detail page in the Claude Console holds the tunnel token, which the eye icon beside it reveals. Treat the value as a secret. Deploying an MCP tunnel without programmatic access requires it, along with a CA (certificate authority) certificate that you generate and register on the tunnel. These two items come on top of the tunnel ID and domain. MCP tunnels on Claude Platform are in research preview.